A platform team that wants to create Anthropic's statement-auditing agent through `POST /v1/agents`, rather than have analysts install it as a Cowork plugin, needs the Managed Agent version. Each agent in the anthropics/financial-services repository ships both ways, described as "Same agent, same skills". For this agent, the Managed Agent cookbook is the directory `managed-agent-cookbooks/statement-auditor`, and it shares its source with the `statement-auditor` Cowork plugin.